JetBrains would prefer zero data retention, CTO Vladislav Tankov said in an August 2026 interview with Anthropic about Claude Fable 5. He added that he saw no other way than retention for Anthropic to understand what was asked and where a classifier may have worked incorrectly. His acceptance came with a condition: reviews should be only to investigate the most serious cases flagged. On those terms he called it a fair tradeoff for access to frontier intelligence.